A folder on the computer's `C:` drive is the recommended place to work in Claude Desktop on third-party (3P) when the results belong in a network folder that Windows keeps available offline through Offline Files. The user attaches the local folder for the task and afterward copies the results to the network folder personally. This avoids the Offline Files hazard, in which the agent's shell command to rename or save a file can delete it locally and on the file server.